**Q: The Pause agent button isn't there when I open an agent in my server's console (self-hosted Claude Managed Agents). Broken install?**

Not necessarily, since the console route has conditions. It applies when the console on your server shows risk detection, and only to an agent that is neither archived nor already paused. If all of that holds, go to **Agents**, open the agent, confirm from the URL that the ID is the one you mean, click **Pause agent**, and confirm.

Otherwise, send the HTTP request `POST $ANTHROPIC_BASE_URL/v1/agents/{agent_id}/pause`. Don't look for a wrapper around it: the SDK has no method for pausing an agent, and neither does the `ant` CLI. Whichever route you take, the pause ends the sandboxes of the agent's sessions, idle ones included.